On its website or in similar public-facing documentation, an organization serving minors with a product built on Anthropic's API(s) should make clear that it complies with the child safety and data privacy regulations that apply to it. The Children's Online Privacy Protection Act (COPPA) in the United States is an example of those regulations. Anthropic's guidelines on serving minors place this expectation under "Regulatory Compliance."